The keys `type`, `media_type` and `data` make up a base64 image source in the Claude API. `type` is set to `"base64"`, `media_type` states the format (for example `"image/png"`), and `data` holds the base64-encoded string. The object sits under `source` in an `image` content block, so the encoded picture travels inside the request body. In Python, for a PNG:

```python
source = {
    "type": "base64",
    "media_type": "image/png",
    "data": "iVBORw0KGgoAAAANSUhEUgAAAAEAAAABCAIAAACQd1PeAAAADElEQVR4nGP4z8AAAAMBAQDJ/pLvAAAAAElFTkSuQmCC",
}
image_block = {"type": "image", "source": source}
```